`ANTHROPIC_IDENTITY_TOKEN_FILE` (or `ANTHROPIC_IDENTITY_TOKEN`) supplies the workload's JWT, and three more variables identify the rule, organization and service account for Claude Workload Identity Federation. An Anthropic SDK client constructed with no arguments reads them all.

```bash
export ANTHROPIC_FEDERATION_RULE_ID=fdrl_...
export ANTHROPIC_ORGANIZATION_ID=00000000-0000-0000-0000-000000000000
export ANTHROPIC_SERVICE_ACCOUNT_ID=svac_...
export ANTHROPIC_IDENTITY_TOKEN_FILE=/path/to/jwt
unset ANTHROPIC_API_KEY ANTHROPIC_AUTH_TOKEN
```

The final line matters, since either of those two variables takes precedence over federation. The SDK also accepts the same settings as explicit constructor arguments.